To review AI-generated work more effectively, new Anthropic employees study the mistakes AI tends to make. Their onboarding also has them practice choosing what to hand to AI and what to handle personally, and it covers three topics for everyone: the 4D AI Fluency Framework, how to manage what agents know, and the speed of the AI exponential. This internal approach to employee education is what Anthropic says it mirrored in the instruction offered by Claude Academy.